A music-licensing search agent reads its model ID from a configuration file, and the developer wants a startup check that switches on the live status line only for models that can feed it.

That status line relies on progress updates, the short notes that Claude writes between tool calls. On the Messages API, they show when `thinking.display` is `"updates"` and the request sends the `thinking-display-updates-2026-08-18` beta, because the setting is in beta. Nine models across four families support the feature, listed here as a Python set:

```python
SUPPORTS_UPDATES = {
    "claude-fable-5-2", "claude-fable-5-1", "claude-fable-5",
    "claude-mythos-5-2", "claude-mythos-5-1",
    "claude-opus-5-6", "claude-opus-5-5",
    "claude-sonnet-5-6", "claude-sonnet-5-5",
}
```

Fable contributes three versions, while Mythos, Opus and Sonnet contribute two each. The check should compare full IDs rather than family names, since support is given per version.